**I'm new to this and want to try the Claude Cookbook harness that reproduces the BrowseComp and DeepSearchQA scores. What do I have to have installed, and does any API key work?**

The harness from the June 25, 2026 notebook needs three things: Python 3.11 or later, the `anthropic` Python SDK at version 0.111.0 or later, and an Anthropic API key with access to three server tools, namely `web_search`, `web_fetch`, and `code_execution`. A key without access to those tools does not meet the requirement. The notebook installs its packages like this:

```python
%pip install -U "anthropic>=0.111.0" pandas python-dotenv
```

You should also be comfortable with the Messages API and basic tool use, and know the agentic loop pattern: call the model, handle its tool use, then call the model again.